**Q: Can I get transcripts of what people do with Claude inside Excel or Outlook? We're a Claude Enterprise org. Do I need a new credential?**

Yes, and your current credential works. On August 26, 2026, the Compliance API local session endpoints, which cover sessions on users' machines, began returning two more kinds of transcript, in beta for Claude Enterprise organizations:

* Claude for Microsoft 365 sessions in Excel, PowerPoint, Word, and Outlook. Their `product_surface` values begin with `office_agents`.
* Claude Science sessions, whose `product_surface` value is `claude_science`.

Authenticate with your existing Compliance Access Key and the `read:compliance_user_data` scope. The `product_surface` value tells you which product a session came from. Match Microsoft 365 sessions on the `office_agents` prefix, since they have several values, and match Claude Science on the exact string.